Each morning Hannah opens Claude Code on her firmware project and retypes the same rule: don't finish until the build check succeeds. She has a script that answers the question exactly, and she wants the rule in force every time without retyping it.

A Stop hook fits her case better than `/goal`. Both fire after every turn in Claude Code, but their reach differs. `/goal` is a session-scoped shortcut: she types a completion condition and it is active for the current session only. A Stop hook lives in her settings file and applies to every session in its scope. It can run a script for deterministic checks or a prompt for model-evaluated ones.

Hannah puts her build script in a Stop hook for the standing rule. For a one-off target in a single session, such as clearing today's lint errors, she types `/goal` with that condition.